# How to remove a user from a workspace with the Claude API

The Claude API has an endpoint named Delete Workspace Member that takes one user out of one workspace in an organization. It belongs to the beta organization endpoints. These steps build the call with curl.

**1. Collect two IDs.** The request path needs `workspace_id`, a string that identifies the Workspace, and `user_id`, a string that identifies the User you want removed. Put them in shell variables named `WORKSPACE_ID` and `USER_ID`.

**2. Form the path.** The route is `/v1/organizations/workspaces/{workspace_id}/members/{user_id}`, and the HTTP method is `DELETE`. The workspace ID comes first and the user ID goes at the end, after `members`.

**3. Add credentials.** Anthropic's example request passes the key as a bearer token in the header `Authorization: Bearer $ANTHROPIC_API_KEY`, so set `ANTHROPIC_API_KEY` in your shell before running the command.

**4. Decide on the version header.** The `anthropic-version` header holds a string and is optional for this endpoint. Anthropic's example includes it with the value `2026-10-21`.

**5. Send the request.**

```bash
curl https://api.anthropic.com/v1/organizations/workspaces/$WORKSPACE_ID/members/$USER_ID \
    -X DELETE \
    -H 'anthropic-version: 2026-10-21' \
    -H "Authorization: Bearer $ANTHROPIC_API_KEY"
```

The two path parameters carry both pieces of identifying information, and the command above sends no request body. The `Authorization` header sits in double quotes so that the shell substitutes the key, while the fixed version header can stay in single quotes.